To find out which submissions have been signed and which remain pending, a Claude user can search by submitter name, by email or by template. Documents that need more than one signature can be sent to multiple signers by email. Both functions belong to DocuSeal, an e-signature plugin that is listed in the Claude marketplace and operated through Claude.